An operations chief at an industrial plant is considering AI agents for systems where a break-in could halt production for weeks. His team believes that highly capable attackers take an interest in the site, and he asks whether ordinary corporate practice is enough.

For his case, Anthropic's guide "Zero Trust for AI Agents" names the Advanced tier, the highest of three after Foundation and Enterprise. Advanced is aspirational for most organizations and goes beyond what they need day to day.

It applies where the stakes demand it. The guide's examples are highly regulated industries, national security applications, and deployments where a breach carries severe operational or financial consequences. If the threat model includes sophisticated adversaries, or the regulatory environment leaves little room for error, the guide says "Advanced is your baseline." For agent identity, that level means hardware-backed identity with attestation.